**Same folder, different outcome for an environment and a vault**

Put `environment_staging.md` and `vault_staging.yaml` at a project's root, neither with a `type` field, and walk the directory with `ant apply` (`ant` CLI 1.30.0 or later). The first becomes a Claude API environment through its name prefix. The second gains no kind, as vault names are ignored given that other tools use `vault.yml` for secrets. Name prefixes are consulted last, after a top-level `type` field and then the immediate directory (`agents/`, `environments/`, `memory_stores/`, `deployments/`, `vaults/`). With CLI 1.34.0 or later, move the vault file into `vaults/` or add `type: vault`.